Bash sandboxing is a Claude Code feature that runs the shell commands Claude issues inside a sandbox. A sandbox, in this sense, is a set of limits that your operating system places on a program while it runs. The feature is off until you turn it on, which you do by running `/sandbox` in Claude Code and choosing a sandbox mode. While it stays off, a shell command that Claude runs, such as a package install or a test run, can change any file you can edit and can connect to any website or server you can reach.